**Self-check: five exercises on Sign in with Claude ID token algorithms**

**1. A team asks whether signing in with Claude is ready for production. What is its status?**
It is a Beta Service: prerelease software offered under the customer's agreement with Anthropic (the Commercial Terms of Service, for example) and the Service Specific Terms. It might not be suitable for production use, and endpoints, parameters and behavior can change while the beta lasts.

**2. An auth service rejects the ID token after a sign-in with Claude. What do you inspect first?**
Read `alg`, the header value that names the token's signing algorithm, and compare it with the algorithm that the service expects.

**3. The header shows ES256, and the app uses Spring Security's OAuth 2.0 login, which is expecting RS256. What is the fix?**
Configure a resolver that returns ES256 as the expected algorithm.

**4. The same mismatch appears with a WorkOS OIDC connection. Where is the setting?**
It is under the connection's **Advanced settings**, where the WorkOS **ID token signing algorithm** should be set to ES256. This control belongs to WorkOS, even though the Claude Console has a setting with the same label.

**5. A different service can't verify ES256 at all, so the app has to move to RS256. Who makes the change, and how?**
A person with the Admin role in the Claude Console organization opens the app from the OAuth apps page (https://platform.claude.com/customers/oauth-apps), sets **ID token signing algorithm** to **RS256** on the **Settings** tab, and clicks **Save changes**. Choosing **ES256** in that field reverses the switch.